A newly promoted associate general counsel has no written style guide and wonders what she will be asked about how her team communicates. In Anthropic's claude-for-legal repository, the litigation-legal plugin's `/cold-start-interview` skill answers that in the House style pillar of its in-house path. When no guide or templates are supplied, the questions cover the board or audit committee memo (format, tone, cadence, with a recent memo as a seed document, redacted being fine) and the reserve memo (format and approver, with a sample requested). They continue with outside counsel directives, meaning email format, cadence and budget posture, then privilege conventions and legal hold. Escalation is also on the list, asking about channel norms and the subject-line convention her team uses.